**For revenue reports through Pushwoosh ManyMoney, I assume I still have to write the SQL myself?**

No. According to its listing in the Claude marketplace, Pushwoosh ManyMoney generates revenue and campaign analytics without you writing SQL or leaving your chat. The plugin connects your AI client to your Pushwoosh project, and you ask for the analysis in natural language. The listing makes the same claim for troubleshooting: the plugin can diagnose why a message failed, again from within the chat and with no SQL. So both a question about campaign performance and a question about a failed delivery can be put to it as plain prompts.